**Why installing the app changed nothing**

Greg, an IT administrator at a logistics firm, rolled out an AI assistant and expected staff to reach connected tools with their work logins straight away. They are still approving each service one by one.

What he wants is the Model Context Protocol (MCP) Enterprise-Managed Authorization extension, which lets an organization control MCP server access centrally through its identity provider. It does not appear automatically. MCP extensions are opt-in and never active by default, and support for this one varies by client.

Greg first checks the MCP client matrix, which shows current implementation status across MCP clients, to see whether his assistant implements `io.modelcontextprotocol/enterprise-managed-authorization`. He also plans work for his own team, because the extension typically requires client-level support from the organization's IT team in addition to the MCP client application.